**Q: I'm sending a small behaviour fix to Anthropic's C# SDK. Is an end-to-end test that exercises the code enough?**

It depends on what the change contains. The CLAUDE.md contributor guide in the anthropic-sdk-csharp repository, which holds Anthropic's official C# SDK for the Claude API, sets two expectations. A behaviour change should arrive with a test that fails before the change and passes after it. And if the work introduces new internal classes, those classes get unit tests of their own; end-to-end coverage alone does not satisfy the guide for them. So an end-to-end test can serve as the failing-then-passing test for your fix, but any new internal class you add along the way still needs its own unit tests.